**Controlling a running Zoom meeting and editing its chat**

Suppose a meeting is in progress and an app must change or remove a chat message. In the Zoom Meetings API, the update is `PATCH /live_meetings/{meetingId}/chat/messages/{messageId}` (operation ID `updateMeetingChatMessageById`), and the deletion is `DELETE` on that same path (`deleteMeetingChatMessageById`). For in-meeting controls, the request is `PATCH /live_meetings/{meetingId}/events`, known as `inMeetingControl`. As the Meetings reference bundled with the Zoom plugin for Claude in anthropics/knowledge-work-plugins shows, all three calls start with the prefix for running meetings, `/live_meetings/{meetingId}`.